**Q: Keys we deactivated still show up in `api_keys` from the Compliance API settings call. Does being listed mean they still have access?**

Being listed doesn't imply access. The effective organization settings endpoint (`GET /v1/compliance/organizations/{org_uuid}/settings`) keeps deactivated Compliance Access Keys in `api_keys`, marked `is_active: false`, so you can review which keys had access in the past.

A second group stays visible too: keys whose only scope is the retired `read:compliance_org_settings`. That scope grants no access anymore, but those keys remain in the list for audit and cleanup. When reviewing the array, look at both `is_active` and `scopes` for each entry.